The cowork-plugin-customizer skill in Anthropic's knowledge-work-plugins repository carries a rule about names that it marks as important: "Never change the name of the plugin or skill being customized." The rule covers more than one place where a name appears. Claude is told not to rename directories, not to rename files, and not to alter the plugin or skill name fields while tailoring a plugin to an organization.